**Q: My understanding is that Anthropic's semiconductor webinar pitches Claude Code as doing something bigger than suggesting the next line of code. Is that accurate?**

Yes. One of the listed learning points for Anthropic's on-demand webinar "Claude Code for Semiconductor Teams" is what "project-level task execution" looks like in practice for hardware design workflows. The term refers to working at the scale of a project, and Anthropic sets it against line-level autocomplete, which works on individual lines of code. Anthropic describes project-level task execution as a step change beyond line-level autocomplete, and the session promises to explain why. Among the speakers is Mahima Rupakula, whose role is listed as Applied AI, Hardware Design at Anthropic.